**Questions and answers: cost and return for Claude Code on Google Cloud**

*Which webinar deals with the cost and value of Claude Code on Google Cloud?*

"How to control costs and show ROI for Claude Code on Google Cloud" does. It is a technical webinar, available on demand on claude.com, built around two questions that it says eventually reach any team running Claude Code at scale. One asks what Claude Code is costing the team. The other asks whether the results justify the investment, which is the ROI (return on investment) of the title.

*What does it offer on keeping costs under control?*

It covers best practices for controlling AI costs. These include spend caps, which are limits on spending, set at three levels: by user, by team and by organization. They also include model access rules that are enforced centrally.

*How does it propose to show that the results are worth the money?*

The webinar teaches teams to connect usage data with productivity signals. Commits, pull requests and cost per commit are the signals it gives as examples for demonstrating the return on a Claude Code investment on Google Cloud.

*What does it say about whether the reported figures can be trusted?*

One of its topics is keeping cost and access data accurate at the infrastructure level. The stated purpose is that the numbers a team reports should "reflect what's happening across every developer's session."

*Who presents it?*

Roy Arsan of Applied AI at Anthropic and Ivan Nardini, a Developer Relations Engineer (AI/ML) at Google Cloud, are the featured speakers.